A hotel group saved 100 concierge replies generated through the Claude API and scored them on Monday. On Tuesday a colleague re-scored the same saved file, without generating anything new, and seven replies changed from pass to fail or back.

The replies were frozen, so the model that wrote them cannot explain the change. This is grader variance: noise that the eval's grader adds on top of model variance. The test for it is the one that happened here by accident, which is to run the grader on the same output twice and see whether the result changes.

A grader should either be deterministic or have measured variance. Since this one gave different results, measure how much it moves across repeated gradings of fixed outputs, and report that figure with the eval's scores.